Volunteers at a food bank email donation offers, and a Go program needs each one as a typed record. The author's regular expressions break whenever Claude phrases a summary differently.

Structured outputs make the Claude API answer in JSON that follows a supplied schema. In the Claude Go SDK, a raw schema is a map placed in the `Schema` field of `anthropic.JSONOutputFormatParam`. Properties are small string maps, `"required"` is a `[]string`, and `"additionalProperties"` is `false`. The struct's tags repeat the schema keys:

```go
type Offer struct {
	DonorName   string `json:"donor_name"`
	NeedsPickup bool   `json:"needs_pickup"`
}

schema := map[string]any{
	"type": "object",
	"properties": map[string]any{
		"donor_name":   map[string]string{"type": "string"},
		"needs_pickup": map[string]string{"type": "boolean"},
	},
	"required":             []string{"donor_name", "needs_pickup"},
	"additionalProperties": false,
}
```

Once `client.Messages.New` returns `message`, a type switch picks out the text block, and `json.Unmarshal` fills the struct from its text:

```go
for _, block := range message.Content {
	switch variant := block.AsAny().(type) {
	case anthropic.TextBlock:
		var offer Offer
		json.Unmarshal([]byte(variant.Text), &offer)
	}
}
```